Turning off thinking, the Claude Platform feature that gets an answer without up-front reasoning on models that allow it, has stable status. It is stable on the Claude API, Amazon Bedrock, Amazon Bedrock (bedrock-runtime), Claude Platform on AWS, Claude Models on Google Cloud in both the Anthropic managed and Google managed forms, and Microsoft Foundry. The feature is eligible for zero data retention (ZDR), although restrictions apply to Covered Models.